**One helper function can't build all three file blocks the same way**

Code that turns a stored Files API file into a Claude Messages API content block needs two shapes. For a PDF, a text file or a picture, the ID is nested one level down, inside `"source": {"type": "file", "file_id": ...}`; that nested form serves both the `document` and `image` blocks. A file bound for the code execution tool uses a flat form with no nesting and no `source` key. That flat block is named `container_upload`:

```json
{
  "type": "container_upload",
  "file_id": "file_011CNha8iCJcU1wXNR6q4V8w"
}
```